While preparing a lesson on planetary orbits, a middle school science teacher wonders whether a moving three-dimensional picture could appear inside the chat with Claude itself, so that he does not have to switch to another program to see it.

The Three.js 3D Viewer plugin, listed in the Claude marketplace, fits that question. According to its listing, it generates and displays 3D scenes, models, and animations directly in the conversation. All three kinds of output are named: whole scenes, individual models, and animations, the last being what an orbit lesson would need. The viewer is interactive, and it runs on Three.js, a JavaScript library for rendering 3D graphics in the browser.

The listing presents the plugin as a demo. He can add it through the "Add to Claude" link at claude.com/marketplace/plugins/threejs-3d-viewer.